**There's a warning at the bottom of my draft minutes about attorney review. That stays in the adopted version, right?**

It doesn't stay. The board-minutes skill in Anthropic's corporate-legal plugin (GitHub repository anthropics/claude-for-legal) tells Claude to add it as a final pre-adoption note, which is stripped before adoption. The note reads:

> This is a draft for attorney review, not adopted minutes. Adopted minutes are the official record of board action and carry legal consequences — a licensed attorney reviews, edits, and takes professional responsibility before adoption. Do not adopt this draft unreviewed.

Its job is to mark the document as a draft until a licensed attorney has reviewed it, edited it and taken professional responsibility for it.